**Message batch results for requests with `url` media**

A message batch on Claude Platform reports the effect of **Allow images and PDFs by URL** request by request. While an organization admin has that Claude Console setting off, every request in the batch that carries an image or PDF with a `url` source gets an `errored` result. Files supplied as base64 data or by a Files API `file_id` keep working, so switching the source type avoids this cause of failure.